`block_binding` is a field inside the `thinking` object of a Claude Messages API request, and it belongs to the preserved thinking feature. It can accompany two of the four thinking types: `"adaptive"` (adaptive thinking) and `"enabled"` (deprecated extended thinking). The `"disabled"` and `"between_tools"` types take no extra fields, so it has no place there. Using `block_binding` requires the `thinking-binding-controls-2026-08-01` beta.